**Worked example: reviewing a DCF model with three symptoms**

Suppose an analyst opens a discounted cash flow (DCF) spreadsheet and follows TROUBLESHOOTING.md from the dcf-model skill in Anthropic's anthropics/financial-services repository. The figures below are hypothetical.

**A cell shows #DIV/0!.** The guide names two causes for this error, division by zero and empty cells. The analyst finds that the divisor cell is empty and wraps the division in the IF pattern that the guide provides for handling zeros:

```
=IF([Divisor]=0,0,[Numerator]/[Divisor])
```

**The implied share price is far too high.** The guide lists four checks, and the analyst takes them in order. Terminal value should not be more than 80% of enterprise value (EV). In this model terminal value is 880 and EV is 1,000, a share of 88%, so the first check fails. Terminal growth should be less than WACC, the weighted average cost of capital. Here growth is 3% and WACC is 9%, so the second check passes. The last two items have no numeric threshold in the guide: the analyst reviews whether the growth assumptions are realistic and considers whether the margins are too optimistic.

**It is unclear whether scenario switching works.** The case selector is the cell that picks the scenario. The guide's test is manual, so the analyst types a different value into the selector cell and watches whether the projection values update. They do, so the selector passes the test.

The repository's README describes models drafted by its agents as work product for review by a qualified professional, with every output staged for human sign-off.